**Success and failure paths in the sample authentication suite**

The sample pytest suite in Anthropic's guide "Scaling agentic coding across your organization" tests an authentication system on both working and failing inputs. Success cases include `test_register_user_success` and `test_login_success`. The failure cases are:

- `test_register_user_duplicate_email`: the email already exists
- `test_register_invalid_email_format`: the email is malformed
- `test_register_weak_password`: the password is too weak
- `test_login_invalid_credentials`: the email is unknown
- `test_login_wrong_password`: the password is wrong
- `test_verify_expired_token`: the JWT has expired